**Before I build dashboards: what shape does a trace from the Managed Agents environment worker take?**

The unit is the work item. In a Claude Managed Agents self-hosted sandbox, the environment worker in the Python, TypeScript, and Go Anthropic SDKs opens one `anthropic.environment.work` span for each work item. Beneath that span you find a span for every tool the worker executes and a span for every request it sends.

One more level appears when the worker sends a tool result back. That request has an SDK span, and the Claude API's span for the same request nests under it. These worker spans appear once OpenTelemetry SDK tracing is configured in the worker's process and the sandbox can reach your observability platform or OpenTelemetry Collector.